**Enterprise admin here. Anything I must do before November 30 for Claude's Plugins change?**

It depends on your Skills setting, and the same rule holds for Team and Enterprise plans. If Skills are already enabled for your organization, no action is needed.

If Skills are turned off, you have a choice to make before November 30, 2026:

- To keep plugins working in Claude Desktop, turn on Skills. This requires an owner, and Cloud code execution and file creation must be on. The Skills setting is renamed Plugins on November 30.
- To block plugins, leave Skills off. Plugins then stop working in Claude Cowork and the Code tab starting November 30.

For organizations using the HIPAA configuration, the BAA doesn't cover connectors, plugins, or skills even when enabled, so PHI must stay out of them.